# Reader questions: how Claude API arrangements affect what the Compliance API captures

**My organization has HIPAA readiness enabled. Where does that fit?**
It is one of three data handling arrangements that Anthropic offers for the Claude API. The others are legacy zero data retention (Legacy ZDR) and Enterprise Frontier Safeguards (EFS ZDR), which is in beta. A feature eligibility table shows the API features that each covers, and the commercial and consumer data retention policies describe standard retention outside all three.

**Does the arrangement decide how long Compliance API data is kept?**
Data reachable through the Compliance API follows a separate retention model from the Legacy ZDR and HIPAA arrangements. The Activity Feed, for instance, retains data for 6 years, and remote session transcripts from Cowork in the cloud and Claude Tag have no default period. Local sessions are where an arrangement makes a difference.

**What is a local session?**
It is a session on a user's own machine, in an app such as Cowork or Claude Code. Ordinarily its transcript is stored for 6 years, or for the organization's finite custom conversation retention period if one is set.

**How does HIPAA readiness change that?**
For an organization with HIPAA readiness enabled, the Compliance API captures Cowork and Claude Code local sessions only. Their transcripts are stored for 30 days.

**And ZDR?**
A local session for which ZDR is in effect is not captured by the Compliance API.

**Which ZDR is that?**
Legacy ZDR. For as long as EFS ZDR is rolling out, Anthropic's documentation uses plain "ZDR" to mean Legacy ZDR everywhere outside the Enterprise Frontier Safeguards guide.